**A migration item that is about capacity rather than code**

Most steps in moving from Claude Fable 5 to Claude Fable 5.2 are edits to Messages API requests, but one involves no code. An organization that made a capacity commitment while running the older model has to plan capacity for the newer model apart from it. The commitment in question is Priority Tier, which covers `claude-fable-5` and does not support `claude-fable-5-2`.